When a session with an agent ends, the feedback people gave it typically vanishes, whatever the agent was built to do, and the agentic loop loses critical context. Making that feedback accumulate, so that it keeps refining what the agent produces, was the goal of an Agent Skills-based framework for self-improving agents. Warp, the AI-powered terminal company, built that framework after identifying disappearing feedback as the real problem with its agents.